**Reviewing an agent's file changes before keeping them**

You may want a Claude Code or Agent SDK agent to edit files while you keep the decision about what becomes permanent. That calls for the original files to stay untouched as the agent works, with its writes collected in a layer of their own. After looking through that layer, you either apply the changes or throw them away. The filesystem arrangement that works like this is an overlay filesystem.